**Giving a second product its own home**

Until now, a veterinary-clinic software vendor has run everything through one shared area of its Claude Platform organization, prefixing key names with "appt-" or "notes-" to tell its two products apart. The organization admin wants a real division for the appointment-reminder product.

A workspace provides it: a separate area with its own members, Developer API keys, and resource limits, under the organization's central billing. Only organization admins can create one. In the Claude Console:

1. Open the Workspaces page at `platform.claude.com/settings/workspaces`.
2. Click **Create workspace**, which opens `platform.claude.com/settings/workspaces/new`.
3. Type a name, such as "Appointment reminders", and pick a color, which serves for visual identification.
4. Finish by clicking **Create workspace** again.

Organization users and developers who work on reminders then have to be added to the new workspace by an admin.